**We get the same type of IT request over and over, often duplicates. Can I stop explaining the routing to Claude Tag each time?**

Yes, put the rule in channel memory, which is where Claude Tag keeps its instructions for a channel. When one kind of request keeps coming into the help channel, the owner can add two things there: who handles that kind of request, and how to treat duplicates. After that, Claude applies the instruction to every later request in the channel, so it doesn't need repeating thread by thread. Because anyone in the channel can read and correct channel memory, the rule can be updated later if a different person takes over that kind of request.